**Rewriting a question as an instruction**

"Identify three countries that use geothermal energy. Include generation stats for each." This prompt opens with an action verb and tells Claude how many countries to cover and what data to add. It stands in for a conversational question that specified neither: "I was reading about renewable energy and geothermal energy sounds neat. What countries use it?" Moving from the question to the instruction is how the Claude Academy course "Claude with Amazon Bedrock" illustrates being "direct".